Instant Website by WeInc, a plugin in the Claude marketplace, makes pages that show only what the user told Claude, according to WeInc's listing. WeInc says that gaps in the user's description are not filled with made-up material. The listing names four kinds of detail that are never invented: reviews, prices, phone numbers and opening hours.